**Handling the Claude API's 4xx errors as a group in C#**

A C# application may want one clause for the Claude API's 4xx exceptions without naming each status class. The C# SDK makes that possible because those exceptions have a common ancestor, `Anthropic4xxException`. Status 429 is a 4xx code too, so an application that treats rate limits as retryable catches `AnthropicRateLimitException` in an earlier clause and lets `Anthropic4xxException` take the rest.